**How one Claude Code session talks to another**

Suppose you have Claude Code open on a Linux machine and a second session on a Mac, and you want one to pass information to the other. Since August 7, 2026, when version 2.1.224 shipped, sessions on macOS and Linux have been able to message each other across any of your machines. Finding the other sessions is the job of `ListAgents`, and delivering the message is the job of `SendMessage`.